Sending unserialised bytes, or streaming an upload from an iterator, through the client's `get`, `post`, `put`, `patch` or `delete` method requires its own argument in the `anthropic` Python SDK 1.x. The `body=` argument that accepted bytes in 0.x no longer fits, since its value always gets encoded as JSON. The argument for raw data is `content=`.

```python
client.post("/v1/example", content=b"raw payload", cast_to=httpx2.Response)
```

Here `httpx2.Response` replaces the 0.x `httpx.Response`, because the SDK's HTTP layer moved to `httpx2`.